Working with agents and with their sessions takes two SDK resources in the Claude Managed Agents beta on Amazon Bedrock, and their Bedrock names win over any different name shown in another Claude Managed Agents guide. PHP code writes `$client->beta->agents` and `$client->beta->sessions`. Java code calls `client.beta().bedrock().agents()` and `client.beta().bedrock().sessions()`. Go has `client.Beta.Bedrock.Agents` and `client.Beta.Bedrock.Sessions`, while C# has `client.Beta.Agents` and `client.Beta.Sessions` with no `Bedrock` segment. In Python, the pair is `client.beta.agents` and `client.beta.sessions`.